Teams that want to know why a support ticket received a given label benefit from a classifier that can justify its choice in plain language. Large language models (LLMs) have this capability: they can state the reasons for a decision in natural language, which adds interpretability and transparency to classification. The Claude Cookbook guide "Classification with Claude", published on May 19, 2024 and built in Python around `claude-haiku-5-5`, cites this as a benefit of classifying with an LLM, alongside the handling of complex business rules and limited training data.